A cold review, in the Claude Cookbook's scheduled repository reviewer recipe (Claude Agent SDK, Python), is the first run on the schedule. No `resume` value is set, so the agent reads the whole repository and answers with the first-review schema. Three things come out of it: a verdict, a set of finding ids, and the `session_id` that the next scheduled run resumes. The recipe's `run_review` function is called without `resume_session_id`, which defaults to `None`.

```python
first = await run_review(
    repo=REPO_DIR,
    label="run-1",
    prompt=FIRST_PROMPT,
    schema=FIRST_REVIEW_SCHEMA,
    max_turns=FIRST_RUN_MAX_TURNS,
)
```